**How wide is Claude's language coverage, and is quality the same everywhere? I'm thinking about Tamil and Welsh.**

Coverage is broad, but quality is not uniform. Claude processes input and generates output in most world languages that use standard Unicode characters. Performance varies by language: it is particularly strong in widely spoken languages, and Claude keeps meaningful capabilities even in languages with fewer digital resources. Neither Tamil nor Welsh appears in Anthropic's published table of scores on Global-MMLU, a multilingual test set, which shows English and 14 other languages for Claude Fable 5.2, Opus 5.6, Sonnet 5.6 and Haiku 5.5. Absence from that table doesn't imply a lack of ability, since Claude is capable in many languages beyond it. Test both languages on your own use case.